**If I write only `"type": "limited"` in a Managed Agents environment and leave out everything else, is that valid, and what stays open?**

All three companion fields are optional, so you can omit them, but then nothing has been opted in. In Claude Managed Agents (beta), `limited` in an environment's `networking` block is deny-by-default, and access comes from these fields:

- `allowed_hosts` lists the hosts to permit.
- `allow_package_managers` (default `false`) permits PyPI, npm and similar registries.
- `allow_mcp_servers` (default `false`) permits the agent's configured MCP server endpoints.

Leaving the flags at their defaults has consequences. Using `packages` without `allow_package_managers: true` fails with a 400. Creating a session for an agent whose declared MCP servers aren't allowed also fails with a 400. With no hosts listed, `web_fetch` and `web_search` return no pages or results.